**The `cp` step errored while I was staging a new self-hosted Claude Managed Agents release with Docker Compose. Starting over from the archive seems cleanest, right?**

Not in this case. Extracting the archive again would erase any fix you made to the new `docker-compose.yml`. A failure in `cp` or in `keep-names.sh`, the script that records database and volume names in `.env`, calls for a narrower retry:

1. Save any edits to the new `.env` and `compose.config.yaml`, because the preparation commands overwrite both files each time.
2. Do what the error message says. Add database or volume names to the old `.env` only if the error asks for them.
3. From the old Compose directory, in the same terminal, rerun only `keep-names.sh` and `cp`.

Rerunning every preparation command is the remedy for a `tar` failure.